`anthropic.BetaManagedAgentsSessionAsyncToolsParamsUnion` is the type of the `AsyncTools` setting for a Claude Managed Agents session in the Go SDK's beta API. Setting its `OfEnabled` variant to a pointer to an empty `anthropic.BetaManagedAgentsSessionAsyncToolsEnabledParams` enables async tools. The value is part of `anthropic.BetaSessionNewParams`, so it is supplied when `client.Beta.Sessions.New` creates the session.

```go
AsyncTools: anthropic.BetaManagedAgentsSessionAsyncToolsParamsUnion{
    OfEnabled: &anthropic.BetaManagedAgentsSessionAsyncToolsEnabledParams{},
},
```